Beekeepers using a hive-tracking app write long inspection logs, and the developer wants a button that turns a log into a short overview. The Files API and the Messages call fit together for this in the Anthropic PHP SDK (0.43.0 or later, no beta header). After the log is uploaded, one user message carries a `document` block with the file's ID, followed by a text block with the instruction:

```php
use Anthropic\Core\FileParam;

$file = $client->files->upload(
    file: FileParam::fromString($content, 'inspection.txt', contentType: 'text/plain'),
);

$message = $client->messages->create(
    model: 'claude-opus-5-6',
    maxTokens: 1024,
    messages: [['role' => 'user', 'content' => [
        ['type' => 'document', 'source' => ['type' => 'file', 'fileID' => $file->id]],
        ['type' => 'text', 'text' => 'Summarize this document.'],
    ]]],
);
```

The named arguments are `model`, `maxTokens` and `messages`. The request asks `claude-opus-5-6` for the summary, and the reply comes back in `$message`.